**When a Grep or Glob search breaks without returning results**

An empty search and a broken search mean different things in Claude Code. If a Grep or Glob search, carried out by the ripgrep program, fails before any result comes back, nobody knows yet whether the files or text exist. Claude Code tells Claude so directly and instructs it to search again, and to tell the user that searches are failing if the retry also fails. A user who sees this once can leave it alone. The message that marks the situation begins `The search failed, so this is not a "no matches" result: matches may exist.`